**My tool failed. What do I send back?**

*Hi! My database tool sometimes hits a table lock while Claude's script is waiting on it. How do I let the script know?*

Send the error as text in the `content` of a `tool_result`. This applies to programmatic tool calling on the Claude API, where Claude calls your tools from code running under the code execution tool (version `code_execution_20260120` or later):

```json
{
  "type": "tool_result",
  "tool_use_id": "toolu_abc123",
  "content": "Error: Query timeout - table lock exceeded 30 seconds"
}
```

Set `tool_use_id` to the `id` of the `tool_use` block you are answering. The running code receives that error message and can handle it as appropriate.